**Is there a way to look at our Coralogix data from inside Claude?**

Yes. Coralogix is listed as a plugin in the Claude marketplace at claude.com/marketplace/plugins/coralogix, where its tagline reads "Explore and debug your Coralogix observability data." Observability data here means the logs, metrics and traces that a team relies on in Coralogix. The plugin is meant to let you explore and debug that data from within Claude, using natural language. The marketplace page has an "Add to Claude" link and names the 16 tools that the plugin provides, among them `get_logs_v1`, `get_traces_v1` and `list_incidents_v1`.